**Q: What's a "compartment ID"? I ran into the term while writing an AWS KMS key policy for Claude's CMEK, and I only know of one ID per workspace.**

There are two identifiers to keep apart. The one you probably know is the workspace ID, which starts with `wrkspc_`. The compartment ID is a different value: a UUID that Anthropic gives each workspace for encryption.

The distinction matters when you use customer-managed encryption keys (CMEK) with AWS KMS. An AWS KMS key policy can name workspaces, and it names them by compartment ID. A quick check while editing the policy is to look at the prefix. If the value begins with `wrkspc_`, you have the workspace ID, and you need that workspace's compartment UUID in its place.